**Reading a difference between two identical benchmark runs**

Suppose an item passes in the first run of a personal benchmark in Claude and fails in the second, with everything else held the same. Since nothing was altered, the flip counts as noise. Neither table of results should be thrown away: when a new model is released, the pair serves as the point of comparison, called the baseline. This step concludes the "Run it twice" exercise in AI Fluency for Scientists (beta) on Claude Academy.